Who answers when a tool call in a Claude Managed Agents (beta) session pauses for approval? The application does, from the loop that reads the session's event stream. Approving everything that pauses is never an acceptable way to write that loop, so a blanket `allow` is ruled out. For a run that nobody is observing, the right response to a paused call is `deny`. These pauses can occur when the agent's toolset uses the `auto` permission policy, supported in the Java SDK from version 2.63.0 onward.